After a product rebrand, the developer of a documentation bot needs to move the agent's saved style guide to a new location and correct a few product names in it. The current script deletes the old document and creates a fresh one.

One call does both jobs in Claude Managed Agents (beta). The style guide is a memory, a text document inside a memory store, and UpdateMemory changes its `content`, its `path`, or both. Changing `path` renames it.

```
POST /v1/memory_stores/{memory_store_id}/memories/{memory_id}
anthropic-beta: agent-memory-2026-07-22

{"path": "<new path>", "content": "<corrected style guide>"}
```

The `memory_id` in the URL is the memory's `mem_...` ID. Create and update address memories differently: create targets a `path`, while update targets the ID of an existing memory. The script therefore needs the style guide's ID, and any `path` in the body is the new location.